**`name`, `description` and `input_schema`**

A client tool definition in the Claude API `tools` array has three parts. `name` is the name of the tool. `description` explains the tool, and it is optional but strongly recommended. `input_schema` is a JSON schema for the shape of the `input` that the model will produce in `tool_use` content blocks, the blocks that represent its use of the tool.

```json
{
  "name": "get_stock_price",
  "description": "Get the current stock price for a given ticker symbol.",
  "input_schema": {
    "type": "object",
    "properties": {
      "ticker": {"type": "string"}
    },
    "required": ["ticker"]
  }
}
```